**Keeping `:heart:` as literal text in Claude Code**

Claude Code's emoji shortcode feature replaces a finished code like `:heart:` with ❤️ in the prompt input and shows a popup of matches once you type something like `:hea`. If you want neither behavior, a single switch in `settings.json` removes the inline replacement and the popup together. That switch is `emojiCompletionEnabled`, and the value to give it is `false`:

```json
{
  "emojiCompletionEnabled": false
}
```